Risk detection's daily limit caps how much its checks spend per day in self-hosted Claude Managed Agents. Checks are the runs that review agent sessions through calls to Claude Haiku 5.5, and they stop when spend hits $2,000 USD. That amount is measured at list prices. An administrator who wants further control over spend can also select fewer agents to review.